**Where's the dead-letter list for Claude Managed Agents webhooks? I want to see which events never made it to my server.**

Nothing like that is kept. In the Managed Agents beta, an event whose final delivery attempt fails (there are up to three per endpoint) is simply dropped. It is not held for later delivery, and nothing signals to you that it was lost.

Treat webhooks as notifications, because they are not a durable log. When your application has to observe every state transition, reconcile against the API by listing the resources or fetching them by ID. For a session in the Python SDK:

```python
session = client.beta.sessions.retrieve(session_id)
```